The Alpha Vantage MCP Server is a market data plugin listed in the Claude marketplace on claude.com, where an "Add to Claude" option lets a user connect it. Its listing describes the data it supplies as covering stocks, options, company fundamentals, earnings, SEC filings, indices, news, exchange rates, commodities and other trading signals. The stated purpose of that data is to support quantitative finance workflows.